**Q: Why does my Claude Desktop Code session compact around 400K tokens when `bedrock/us.anthropic.claude-opus-5` has a 1M window? Is our LLM gateway misconfigured?**

That size is the default. A session in the Code tab compacts, meaning it summarizes the conversation and continues from the summary, at an auto-compact window that Anthropic tunes per model. On a model ID that contains the name of a current model with a native 1M context window, such as `bedrock/us.anthropic.claude-opus-5`, that point is near 400K tokens.

Two exceptions apply. Some sessions, such as scheduled tasks, compact at a larger size. On Claude Desktop versions earlier than 18.19841.1, a Code session on these models compacts near the context window that the session assumes.